# Decision guide: who can resolve a self-hosted Agent Proxy refusal?

Some errors around Claude Code's self-hosted Agent Proxy can't be fixed by editing the proxy's settings. Match the message to the person who can act. A runner is what runs the sessions, and a bundle is a set of allowed domains and credentials that applies to sessions.

**You, in a browser.** An error containing both `nothing was done` and `behind your organization's agent proxy` means that Anthropic refused Claude's call to a built-in session tool, for example an attempt to start a session in an Anthropic-hosted environment. Start a session in another environment yourself at claude.ai/code.

**You, with a diagnostic first.** `Proxy refused to open a tunnel: 403` in a session can mean that Anthropic refuses the proxy for your organization. Run `claude self-hosted-agent-proxy doctor` and read its `API:` line.

**An organization admin.** For `source IP is not in this environment's allowed_source_cidrs allowlist`, the admin who set the environment's address list can add the refused machine's outbound address. That machine can be the proxy, an orchestrator, or a runner that registers directly. Your Anthropic account team can add it too.

**Your Anthropic account team.** Three cases end here:

* A 403 during setup says something is "not enabled for this organization". Ask about the organization of the key.
* Sessions stay queued, and a `[runner:error]` line in the runner's log says to remove `--agent-proxy-url`.
* `this host is served by a built-in integration` appears and sessions still need the host. The proxy refuses that host for this session whatever you change in the bundle. For `github.com`, check the Anthropic-managed git requirements first.